The Claude upgrade page, at claude.ai/upgrade, is where a Pro subscription is actually purchased. On that page you click "Get Pro plan", pick a billing period (monthly or annual), fill in your payment information, and click "Subscribe". By default, the subscription will then renew automatically at the end of each billing period, and it can be canceled at any time.